Australia's eSafety Commissioner, the Australian Government's independent online safety regulator, uses its legal powers to protect Australians. It does this through its complaints reporting schemes, and the powers apply across most online services and platforms. The Claude Help Center lists this among the Commissioner's functions in its article on Digital Industry Standard (DIS Standard) compliance.